An independent researcher runs a batch of older blog posts through a check for Claude's hidden labels, finds none, and starts filing them all as human-written. That step goes too far. The absence of a detected Claude mark (a watermark embedded in text or a C2PA Content Credential on a file) doesn't mean the content wasn't AI-generated or processed by Claude. A post generated by a Claude model before marking was supported for that model may carry no detectable mark. Other causes include heavy editing, paraphrasing or translation, a passage too short for a reliable signal, stripped file metadata, or a platform, feature or file type where that marking type wasn't supported. A more accurate label for those posts is "no mark detected."